A firm that keeps a set of approved templates for its legal documents can draft from those templates without leaving Claude. The Claude marketplace plugin built for this purpose is Smarter Drafter. According to its listing, the output is client-ready legal documents, and the starting material is the firm's own approved templates. The marketplace page offers an "Add to Claude" link for the plugin.